**Enterprise Admin Console: no secrets in the configuration**

The Enterprise Admin Console is the Anthropic-hosted place where administrators manage Claude Desktop 3P settings in a browser. It has no field for API keys, bearer tokens, or passwords, and administrators should not enter them. The console refuses to save any API key, token, or secret that it recognizes anywhere in the configuration. One exception exists: the client secret of a Google Desktop-app OAuth client is accepted in the settings for Google sign-in to the inference provider or to a managed MCP server.